How long will the app be down, and what must be saved first? The product owner of a home-renovation estimator asks this when the team decides to redeploy 0.16.x of self-hosted Claude Managed Agents on Kubernetes.

An outage has to be planned. Before the old release goes back in, the team stops its clients, lets running sessions finish if they can, and then stops any workers that it started itself.

The target version adds a step. When the old release is 0.16.x or earlier, sessions can lose files as it starts, so needed files are copied out beforehand. Recovery of those files is possible only on Docker Compose. Since the estimator runs on Kubernetes, the advance copy is the team's only protection, and saving the estimate files goes on the checklist ahead of the redeploy itself.